`schedule.upcoming_runs_at` lists the next fire times of a Claude Managed Agents scheduled deployment (beta), which lets you confirm that the schedule was set correctly. It arrives in the deployment object returned on creation, alongside `id`, `status`, `paused_reason`, and `schedule.last_run_at`:

```json
{
  "id": "depl_01xyz",
  "status": "active",
  "paused_reason": null,
  "schedule": {
    "type": "cron",
    "expression": "0 20 * * 5",
    "timezone": "America/New_York",
    "last_run_at": null,
    "upcoming_runs_at": [
      "2026-05-09T00:00:00Z",
      "2026-05-16T00:00:00Z",
      "2026-05-23T00:00:00Z"
    ]
  }
}
```